After a month of letting Claude choose models for his newsroom, a digital tools manager has a page of observations. Some routing choices suited reporters well, and others did not. He isn't sure where to send the notes.

Auto, the model router in unified Claude that is in beta for Enterprise plan organizations, has a feedback box for this purpose. Once Auto is on, he goes to Analytics, selects "Auto model" in the sidebar, and scrolls to the bottom of the page. A box there asks "How is Auto working for your organization?", and he can use it to tell Anthropic what's working and what isn't. The same page also shows Member feedback, which summarizes an optional survey that admins can send to their own end users. Analytics for Auto isn't available for some organizations.